`allowed_modes` is the value that tells you whether an AWS account can use a given model with zero data retention (ZDR) on Amazon Bedrock. It comes from the request under "Check a model's effective mode and allowed modes" in AWS's data retention guide, which only the `bedrock-mantle` endpoint offers. Read it for each model before you switch the account's retention mode to `none`. A list that contains `none` means the account can use that model with ZDR. A list without `none` means you leave the mode as it is and contact your Anthropic account team. Accounts or projects that serve Claude Fable go straight to the account team.